A leaked connect token for a Claude Enterprise MCP tunnel remains partly usable after revocation, for as long as its open connections last. That period is within about 5 minutes, or within 1 hour during an outage of Anthropic's token check. In that time the holder can take requests meant for your MCP servers, and those requests can fail. The token alone does not let the holder read them.